Gating by `member` name in a `confirm` callable cannot single out purchases, sent messages or accepted terms. In the beta browser toolset of Anthropic's Python and TypeScript SDKs, those outcomes happen through ordinary members such as `left_click` and `type`. For a person to approve them, `confirm` has to ask about those members as well. A Python callable that questions a person about each member in a gated set would extend the set like this:

```python
GATED = {"javascript_exec", "file_upload", "left_click", "type"}
```